**Removing the inactivity limit for a slow-paced lab assistant**

A chemistry teaching lab uses a Go service and a Claude Managed Agents agent that calls a custom tool to read instrument values. Long gaps pass between readings, and the developer doesn't want the SDK's tool execution to end because nothing happened for a while.

The Go SDK's session tool runner runs allowed custom tool calls, sends their results and reconnects. Its options struct, `anthropic.SessionToolRunnerOptions`, has a `MaxIdle` field, and a pointer to a zero duration gives the runner no idle timeout:

```go
runner := client.Beta.Sessions.Events.NewToolRunner(runCtx, session.ID, anthropic.SessionToolRunnerOptions{
    Tools:   []anthropic.BetaTool{readInstrument},
    MaxIdle: anthropic.Ptr(time.Duration(0)), // no idle timeout
})
defer runner.Close()
```

The runner can still stop. `runCtx` is cancelled when the service's own event-following function returns, so that function has to keep reconnecting until the turn is over.